At a construction firm, the developer of a site-reporting workflow can't get any of the company's own add-ons onto Claude in Slack. Each returns `400` with `plugin_not_available`. One that Anthropic publishes for Claude Tag went in without trouble.

That pattern points to an organization setting. In the Claude Tag API, which is in beta and limited to Claude Enterprise organizations, plugins are added to a Bundle, a set of instructions and access attached to Slack channels or workspaces. One condition for adding is that the organization hasn't turned skills off in claude.ai. Plugins that Anthropic publishes for Claude Tag are exempt from this condition, which explains the single success.

The developer should find out whether skills are off. While they are, Update Bundle Plugins refuses the company's plugins, and it stores nothing from a request that includes one.